An IT coordinator at a university research lab keeps a spreadsheet of who holds which kind of access in the lab's working areas on the Claude platform. He wants the access column to use the platform's own labels, and he needs the full list of them.

The Claude platform Workspaces API defines these labels in the `WorkspaceRole` type, which has five values:

- `"workspace_admin"`
- `"workspace_billing"`
- `"workspace_developer"`
- `"workspace_restricted_developer"`
- `"workspace_user"`

Every value starts with the prefix `workspace_` and uses lowercase letters with underscores. The coordinator should keep `"workspace_developer"` and `"workspace_restricted_developer"` as separate entries, because they are two distinct roles. Restricting the spreadsheet column to these five strings keeps it aligned with `WorkspaceRole`.